**Q: Scope for reading Zoom Contact Center operation logs?**

Use `contact_center_operation_logs:read:admin`. The classic OAuth scopes reference in the Zoom plugin for Claude, found in the `anthropics/knowledge-work-plugins` repository, describes this scope as "Read permission for Operation logs" and places it among the ContactCenter scopes. Unlike many Contact Center scopes that group several endpoints, it is associated with exactly one API, List operation logs. The plugin's reference gives Zoom's developer page at https://developers.zoom.us/docs/integrations/oauth-scopes/ as the origin of its scope list.